A marketing-copy service serves customers in two places: through Amazon Bedrock and through workspaces on Claude Platform. Its admin plans to accept new terms so that Bedrock requests from eligible customers aren't stored, assuming that only the AWS side will change.

The assumption fails under a specific pair of conditions. Suppose the Anthropic organization chosen for setting up zero data retention (ZDR) on Amazon Bedrock has Legacy ZDR, and it also serves end customers on Claude Platform. Accepting the terms then switches ZDR on for Claude Platform as well, in every workspace that doesn't have 30-day retention.

Only eligible business customers may be offered ZDR on the models the terms cover, so the order of work matters. The service first separates its Claude Platform traffic into eligible and not eligible groups, and the admin accepts the terms afterward.